**Which ports to forward for MCP Apps in the Inspector**

Forwarding only the web port of the MCP Inspector is not enough for its Apps tab, which renders tools that carry UI, because two more listeners are involved. Port `6275` is the default for the sandbox that holds the app's frame. Port `6278` is the default for the app origin, the listener that serves an app's document when its UI resource declares `_meta.ui.domain`. Expose or forward both alongside the web port. To choose different numbers, use `MCP_SANDBOX_PORT` for the sandbox and `MCP_APP_ORIGIN_PORT` for the app origin.